An internal wiki page for a dental-supply ordering assistant says "catch the payment error and the permission error" without naming them. Squads working in different languages each charge clinics' own Claude organizations, and each guesses a different spelling.

For Claude Platform OAuth linked billing (beta), the Anthropic SDK classes to catch are these:

| SDK | `402` | `403` |
| --- | --- | --- |
| Base name | `PaymentRequiredError` | `PermissionDeniedError` |
| Ruby | `Anthropic::Errors::PaymentRequiredError` | `Anthropic::Errors::PermissionDeniedError` |
| Java, PHP | `PaymentRequiredException` | `PermissionDeniedException` |
| C# | `AnthropicPaymentRequiredException` | `AnthropicForbiddenException` |

The C# `403` name is the one that can't be derived from the others, because it says "Forbidden". Go has no per-status class and uses `*anthropic.Error` throughout. Since a class covers every error with its status, read the error code after catching it to learn which refusal occurred.